`claude plugin install --config` is one of two routes for the settings of an MCP server bundled inside a Claude Code plugin. It belongs to the `claude plugin` family of commands, which run from your shell or a script. The other route is the **Configure** item in `/plugin`, the panel you open inside a Claude Code session.